A content-carrying `system` message, one with `text`, `tool_addition` or `tool_removal` blocks inside the Claude Messages API `messages` array, is constrained by what comes after it. The next turn must be an `assistant` turn, unless the message is the end of the array. It also may not be inserted between a `tool_use` block and the `tool_result` that answers it. Each violation produces a 400 error. These rules apply, together with a rule on the preceding turn, on the select models that support mid-conversation system messages.